`prompts/02-gap-inventory.md`, the gap inventory prompt of Anthropic's Claude Code Migration Kit, tells Claude to work through its list of sites with the complex cases first. For each site, Claude traces how the value actually flows through the code and proposes the target translation, citing the call sites that prove it: where the value is created, where it changes and where it escapes. After the first 20 rows, Claude is to stop and show the human before fanning out to parallel agents.